**Setting up Linux for Swift code intelligence in Claude Code**

For Swift code intelligence in Claude Code on a Linux machine, the starting point is the swift.org download page, https://www.swift.org/download/. Downloading Swift there and installing it brings in the Swift toolchain, and the toolchain carries the Swift language server with it. That server is SourceKit-LSP, whose `sourcekit-lsp` command should be reachable in the PATH once Swift is in place. It is the server used by swift-lsp, Anthropic's Claude Code plugin for `.swift` files.